**Carta Healthcare and Claude: questions and answers**

*What's next for Carta Healthcare's AI work? Their Lighthouse platform already handles a lot of surgical cases, so where do they go from there?*

In the Claude customer case study about the company, Carta Healthcare said it planned to expand its AI capabilities to handle more complex clinical registry scenarios. The example it gave was cases that involve multiple procedures. For background, Lighthouse is Carta Healthcare's platform for clinical data abstraction, the work of pulling answers to registry questions out of physician notes, lab results, surgical reports and other medical records, and Claude serves as its AI engine. The expansion to multi-procedure cases was described as a plan for the future.

*I assumed Carta Healthcare treated Claude as a finished project once Lighthouse was running. Is that right?*

No. Andrew Crowder, Vice President of Engineering at Carta Healthcare, described the relationship as one the company intended to grow. In the Claude customer case study on Carta Healthcare, he said the company was excited to grow its usage of Anthropic's models, and added: "We also look forward to expanding our technical relationship as we explore new possibilities with Claude." Carta Healthcare uses Claude to power Lighthouse, its platform for clinical registry abstraction, and Crowder's remarks expressed the company's intention to use Anthropic's models more and to deepen that technical relationship.

*Quick check: Carta Healthcare runs Anthropic's models through Amazon Bedrock, and that helped it roll out new models fast?*

Yes, according to Andrew Crowder, VP of Engineering at Carta Healthcare. In the Claude customer case study on the company, he said: "Carta Healthcare's implementation of Anthropic models via Amazon Bedrock has allowed for rapid and secure deployment of the newest models." His claim covers both speed and security. The same case study says security was the deciding factor in Carta Healthcare's model selection, and that Claude's availability in Amazon Bedrock gave the company data privacy protections and assurance that customer data wouldn't be used for model training.